**How much TypeScript message code needs editing for `@anthropic-ai/sdk` v1?**

Usually little. Object literals that state a role, like `{ role: "user", content: "Hello, Claude" }`, type-check the way they always did. An exception is a system message containing an image block, which no longer compiles: system content is limited to a string or text blocks, and in `beta` also `tool_addition` and `tool_removal` blocks. The cause is that the former single interface is now a union of three role types under the name `MessageParam`.